**Q: What does "Yes (qualified)" mean in the Claude API data retention eligibility tables? Are my prompts kept or not?**

Your prompts aren't stored, and neither are Claude's outputs. The qualification refers to something else: the feature needs a bounded technical artifact in order to function, and that artifact is retained for a short time. The Details column on the feature's row names it.

Anthropic's retention commitments govern these features. Only what the feature technically needs is kept, it is purged on the shortest practical time to live (TTL), and it is never used to train models without your express permission. Each feature's own page describes what is held and, where a specific TTL applies, for how long.